**Why highlighted text disappears after a keypress**

Typing a character, pressing `Enter`, or tapping a plain arrow key removes the highlight from selected text in Claude Code's normal prompt view. Navigating with `PgUp`, `PgDn`, `Ctrl+Home`, or `Ctrl+End` leaves it in place, and so does combining `Shift`, `Alt`/`Option`, or `Cmd`/`Win`/`Super` with `Home`, `End`, or an arrow. Interrupting a response or closing a dialog with `Esc` also preserves it, unless `Esc` is bound to the `selection:clear` action. Keys outside that list clear it. These rules describe fullscreen rendering, the CLI's research preview renderer.